**Attaching a Claude Tag Bundle to the same Slack target twice**

Suppose a Claude Tag Bundle has been attached to a Slack channel, and the same attachment is requested a second time. The response is the Bundle Target that already exists, meaning the record that links this Bundle to that channel. Slack workspaces are treated the same way as channels in this respect. The request in question is:

```
POST /v1/organizations/claude_tag/bundles/{bundle_id}/targets
```

This behavior belongs to Attach Bundle, an endpoint in Anthropic's beta Organization API.